**Annotated transcript: an assistant declines to rerun the job**

A coding assistant is helping a developer with a Claude Managed Agents (beta) session in which the agent wrote a dynamic workflow and completed a run. The developer has approved the paid turn needed to have the agent print that workflow.

**Assistant:** The agent printed something. It is the agent's copy, written again from its context, and not a record, so I compared it with this run's `workflow_run.created`. Two phase names differ.

*Note: the event cuts names to 64 characters, so a longer printed name can still match. These two names were short and plainly different.*

**Developer:** How could it get its own workflow wrong?

**Assistant:** The primary thread has an `agent.thread_context_compacted` event after the run started. Following that event the agent may no longer hold the workflow.

*Note: compaction makes the loss possible, not certain. The name comparison is what rejects this printout.*

**Developer:** Then have it do the whole job over and print the workflow afterward.

**Assistant:** That would show a different workflow. Each new run gets a new one, so the old text would still be missing.

**Developer:** What's left?

**Assistant:** The run's events and threads. I'll work from those and say so when I propose a change.

*Note: mismatched names and a lost workflow are two of the situations that end this way. A session with no run yet, a run still open, an archived session and a user who declines the paid turn lead to the same fallback.*